Adobe for Claude can search, organize, and summarize content directly from a Claude conversation. For this Adobe plugin, which is listed in the Claude marketplace, the capability covers three things. It finds Creative Cloud assets, it summarizes documents, and it manages files, and the user does all three from the conversation itself.